The `main.tf` for a library's reading-recommendation agent is written, and its provider block reads `var.organization_id`. The developer has never run it. He isn't sure which command comes first or where to find the ID that the variable expects.

With the Anthropic Terraform provider (beta), a first apply follows this order: sign in, supply the organization ID, then initialize, plan and apply.

```bash
ant auth login
export TF_VAR_organization_id="00000000-0000-0000-0000-000000000000"

terraform init
terraform plan
terraform apply
```

He replaces the zeros with his real organization ID. It appears in two places: the Organization settings page in the Claude Console, and the output of `ant auth status`. The `ant auth login` command saves his login in a profile, a named configuration file that the provider uses. `terraform init` installs the provider from the Terraform Registry. The commands require the `ant` CLI and Terraform 1.11 or later.